Leaving off the `--no-prompt` flag and manually creating directories that bypass the manifest are two common failures in Falcon Foundry development. A CLI guard hook validates commands in order to prevent failures like these. The hook belongs to the CrowdStrike Falcon Foundry plugin for Claude, whose listing says it enforces platform-specific patterns that are hard to pick up from documentation alone.